**Am I right that signing the k12-teacher-skills CLA doesn't make me guarantee my contribution is fit for purpose?**

Yes, with two exceptions. Under Section 6 of Anthropic's Individual Contributor License Agreement (CLA) v2.2 for the k12-teacher-skills GitHub project, you provide your Contributions on an "AS IS" basis, without warranties or conditions of any kind, whether express or implied. The disclaimer names title, non-infringement, merchantability and fitness for a particular purpose, and it is written "without limitation," so those four are examples and not the whole list. The exceptions are cases where applicable law requires otherwise and cases where something different has been agreed to in writing.